A developer deciding which API to call for a task like "produce this deliverable, grade it, and revise until it passes" is describing an outcome. On the Claude API, on Claude Platform on AWS and on Claude Models on Google Cloud (Anthropic managed), the route is the same. It is listed with beta status and with support for all models, and its name is the Managed Agents API.